The PaidSync connector is the part of the PaidSync plugin, listed in the Claude marketplace, that links Claude to outside accounts. It comes included with the plugin and connects to mcp.paidsync.ai. Through it, Claude reaches the user's own ad accounts, such as Google Ads, Meta and TikTok, as well as GA4, Tag Manager, Search Console and Merchant Center.